**Q: Could someone give me a curl command I can paste to see our org's members? I have a compliance API key for Claude but I'm not sure where it goes.**

The key goes in the `Authorization` header as a Bearer token. This command calls the Claude Compliance API's List organization users endpoint:

```bash
curl https://api.anthropic.com/v1/compliance/organizations/$ORG_UUID/users \
    -H 'anthropic-version: 2026-10-21' \
    -H "Authorization: Bearer $ANTHROPIC_COMPLIANCE_API_KEY"
```

Before running it, set two shell variables: `ORG_UUID` to your organization's UUID and `ANTHROPIC_COMPLIANCE_API_KEY` to your compliance API key. The `anthropic-version` header is set to `2026-10-21`. A 200 response contains `data` with the current members, plus `has_more` and `next_page` for pagination. Since no `limit` is given, the call returns at most 500 members.